Stopwatch timing is how the developer of a brewery's inventory assistant guesses which Claude API calls got preferred treatment: quick replies are marked as prioritized and slow ones as ordinary.

The Messages API reports the answer directly. The response's `usage` object includes a `service_tier` field naming the tier assigned to the request, for example `"priority"` for Priority Tier, where requests are prioritized over all others. With the Python SDK and Claude Opus 4.8:

```python
client = anthropic.Anthropic()

message = client.messages.create(
    model="claude-opus-4-8",
    max_tokens=1024,
    messages=[{"role": "user", "content": "Draft a reorder note for pale malt."}],
    service_tier="auto",
)
print(message.usage.service_tier)
```

The request parameter says which tiers may be used, and the `usage` field says which one was assigned. Priority Tier needs an existing capacity commitment, which is no longer sold; service tiers are legacy.